**Q: Our "process documentation" is honestly a few email threads, some bullet lists and a rambling write-up. I figured I have to clean it all into a proper SOP before Claude can chart it, right?**

No, perfect formatting isn't required. Claude can pull process structure out of narrative descriptions, bullet lists, scattered emails or step-by-step instructions. From that material it identifies decision points, parallel workflows and conditional logic, and maps the underlying process as a flowchart. Upload what exists today. After Claude produces the diagram, you can keep working with it in the conversation to revise and refine the process as needed.